# Worked Example: From Test Run to New Tests in `code-quality`

This walkthrough traces how three parts of `code-quality` are written to connect. `code-quality` is the sample Claude Code plugin in the plugin-structure skill of Anthropic's plugin-dev plugin. Suppose a Python project uses pytest and has some functions without tests.

**The command.** The instructions in `commands/test.md` have Claude first identify the test framework, with Jest, pytest and RSpec given as examples; here the answer is pytest. The command then calls for running all tests, producing a coverage report and identifying untested code. Once the run finishes, it offers three follow-ups: fix failing tests, generate tests for untested code with the plugin's `test-generator` agent, or update documentation based on test changes.

**The agent.** Choosing the second option brings in `agents/test-generator.md`. Its process analyzes the code, maps all execution paths, designs inputs covering those paths, defines the expected outputs as assertions, and writes the tests in the project's framework, which in this case means pytest. The resulting tests are meant to include happy path scenarios, edge cases and boundary conditions, verification of error handling, mock data for external dependencies and clear descriptions.

**The skill.** According to the agent's file, `test-generator` automatically loads the `testing-patterns` skill for project-specific test conventions, just as the `code-reviewer` file says that agent loads `code-standards` for project-specific guidelines. Each skill occupies its own subdirectory with a `SKILL.md`. `skills/testing-patterns/` also carries an `examples/` folder with `unit-test.js` and `integration-test.js`, and `skills/code-standards/` carries `references/style-guide.md`.